`max_tokens` is normally one of the fields that a resuming request may change under Resumable Messages, the beta feature that continues a stopped turn with a token. One combination calls for leaving it alone: prompt caching on Claude Models on Google Cloud (Google managed) through the Python, Go, Java, or PHP SDK. There, send the same value for the whole turn instead of ordering the request body's fields.

The name in each SDK:

```text
Python: max_tokens
Go:     MaxTokens
Java:   .maxTokens()
PHP:    maxTokens
```